"Wrong predictions" is a troubleshooting entry in `label_transfer.md`, the file on scANVI reference mapping in the scvi-tools skill of Anthropic's bio-research plugin. Reference mapping, also called label transfer, predicts cell types in unannotated query data using a model trained on annotated reference data. According to the file, incorrect cell type labels arise when the reference doesn't match the tissue of the query. The solution it gives is to use a tissue-appropriate reference.